Four situations change how a Sign in with Claude app (beta) reaches its users. An app with Linked billing follows the Linked billing publishing process. An organization-only app needs no review to go live. With invoiced billing, the app is live the moment you publish it. With an EU default workspace, the Claude Console can't send the review, so you contact Anthropic support. Outside these cases, a tested OAuth app opens to all Claude users once you publish it and Anthropic's review approves it.